A platform administrator sets up a Google Cloud service account key so that Claude Code sessions behind the self-hosted Agent Proxy can work with one storage bucket. Reads succeed, yet uploads are refused with a 403 that starts `request refused by the agent proxy, not by Google:`.

The key's path prefix is the thing to check. It must name the bucket or project and end in `/`, and uploads need a prefix of their own:

```
/storage/v1/b/<bucket>/
/upload/storage/v1/b/<bucket>/
```

With only the first prefix, uploads aren't covered. Clients must also upload in one request, since the proxy refuses resumable uploads. If the same key is used for BigQuery, the administrator shouldn't count on the prefix as a data boundary, because a prefix doesn't limit the data that a BigQuery job reaches.